Subscribing to a Zoom meeting's audio, video, transcription, share and chat streams, and sending keep-alive pings, happens on the media WebSocket of an RTMS (Real-Time Media Streams) bot. Before that connection, the partner-built Zoom plugin's RTMS bot guide (Anthropic's knowledge-work-plugins repository) has the bot complete a handshake: it creates an HMAC-SHA256 signature, sends the handshake message and gets session confirmation back. That earlier exchange takes place on the signaling WebSocket.